Credentials that rotate or are generated on demand, like a short-lived token pulled from a vault, can be supplied to Claude Code by a command. Claude Code executes it with `cmd` on Windows or `/bin/sh` on Linux and macOS, then attaches whatever it outputs to model requests as both the `Authorization: Bearer` header and the `X-Api-Key` header. The setting that names this command is `apiKeyHelper`.